**Preparing for a call with a law firm's relationship partner**

A legal team heading into a conversation with a law firm's relationship partner needs to know which billing entries look off-pattern and which matters have drifted from budget. Claude Cowork can bring both to light ahead of that call. Claude Academy files this workflow under Legal with a listed time of 10 minutes, and its name there is Outside counsel management.